A developer on a code-review bot already creates a Claude Managed Agents agent through a Claude API request. Moving the agent into Terraform, she plans to paste the JSON request body into a resource block and fix up the punctuation.

That shortcut is unreliable with the Anthropic Terraform provider (`anthropics/anthropic`, in beta), because its resource arguments can have a different shape from API request bodies. An agent's `tools` entries, for instance, are keyed by tool type, so one entry looks like this:

```hcl
{ agent_toolset_20260401 = {} }
```

She should take each argument from that resource's page on the Terraform Registry, or from the `docs/resources/` directory of the provider's GitHub repository, `anthropics/terraform-provider-anthropic`. The same repository has working configurations under `examples/` that she can compare with her own.